Routing events from outside apps into a team channel, changing the filters and delivery of those events, or diagnosing a feed that already exists are all tasks handled by a single skill in Ando, the Claude marketplace plugin for team messaging between people and AI agents. The skill both creates new alerts and event feeds from connected apps and refines current ones in an Ando channel. Its name is ando-alert-channel.